Two plugins in Lena's monorepo share some agent definitions, so she pointed one plugin's manifest at `./../shared/agents/reviewer.md`. The agent never appears in Claude Code.

Claude Code requires every component path in `plugin.json` to resolve inside the plugin root. A path that lands outside it doesn't load, and `..` is the usual cause. Lena can confirm the problem in two places. The **Errors** tab of `/plugin` shows `<component> path escapes plugin directory: <path>`. Running `claude plugin validate` reports `Path contains ".." which could be a path traversal attempt`.

Server configuration files have a message of their own: for an `mcpServers` or `lspServers` file, `path not read` means the path is absolute or contains `..`.

To fix her plugin, Lena places the agent file under the plugin root and refers to it with a path such as `./agents/reviewer.md`.